A traveler asks Claude to help plan a trip and is shown Booking.com and TripAdvisor together, with a choice of which to use. Claude behaves this way because the traveler has linked both services and either could do the job. For connected apps, as these linked services are called, the decision belongs to the user whenever more than one fits the request. Claude makes no silent selection, and it proceeds once an app has been chosen.